**Answer quality slipped after we went to Claude Opus 5.6. Back on Claude Sonnet 4.6, my usual fix was re-adding the thinking budget. Same trick here?**

That fix won't work on Claude Opus 5.6. Re-adding `budget_tokens` means setting `thinking.type` to `"enabled"`, and Claude 4.7 and later models reject that value with a 400 error. It worked before because Claude Sonnet 4.6 and Claude Opus 4.6 still accept extended thinking, the fixed-budget mode, even though it is deprecated on them. On the newer model, stay on `"adaptive"` and adjust depth through `output_config.effort`, comparing levels on your own evaluations. Also look at `stop_reason`: if responses end with `max_tokens`, raise `max_tokens` or lower the effort level.